Ingrid's game studio localizes quest dialogue with an agent that runs on Managed Agents. Release week is close, and she remembers that the studio's player-support bot, which calls the Messages API, gets handled ahead of ordinary traffic under an older contract. She wants the localization agent to get the same treatment.

The support bot is benefiting from Priority Tier, one of the Claude API's service tiers, which are the legacy service levels named Priority Tier, Standard and Batch. Service tiers are not available in Managed Agents, so the localization agent cannot use Priority Tier, even though the studio holds a commitment. The Messages API is where that commitment takes effect, on select models and until the contract end date. New commitments are not sold, and Anthropic directs organizations that need guaranteed capacity to contact sales at https://claude.com/contact-sales.